# Pooled group budgets on Claude Enterprise plans

Claude Enterprise plans have two ways to limit what a group spends, and they work differently. A group spend limit applies to each group member separately, so every person in the group gets the same monthly limit. A pooled group budget, which is in beta for Enterprise plan organizations, adds one shared monthly amount that all members of the group draw from. The pooled budget sits on top of each user's own monthly spend limit.

Each request is counted twice: once against the user's own monthly spend limit and once against the group's pooled budget. A user stops when their own limit runs out, or when every pooled budget they can use is used up.

A used-up pooled budget affects the whole group. Usage pauses for every member until an admin raises the budget or the budget resets for the new month. Once the amount is raised, members can send messages again right away.

The shared amount is not an equal share for each person. Suppose a team of ten has a pooled budget of $3,000. Setting the member monthly limit to $300, which is the pooled budget divided by the number of members, brings the team back to one-person limits, and the benefit of a shared budget is lost. The member monthly limit has a different job: it is a guard rail against unusually high use by one person.